A developer at a real-estate listings site reaches the office mail server by its short nickname, `mailbox`, and entered that name when configuring alerts. The site's listing-writer agents run on a self-hosted Managed Agents server, whose risk detection feature emails about new high-risk sessions. The server log contains:

```
the certificate is not valid for the configured host
```

This error concerns a name mismatch: the value in `mail.host` isn't one that the mail server's certificate covers. The fix is to set `mail.host` to a name that is on the certificate. If the certificate lists `mail.example.com`, for instance, that is the value to use in place of the nickname. The `check-mail` command displays the same error, and the Managed Agents server should be restarted once `mail.host` is corrected.